Background tasks in Claude Code, such as session title generation, run on the small/fast model, which is normally a Haiku-class model. Amazon Bedrock changes that default in two ways. On the Invoke API, Claude Code gives these tasks to the default Sonnet model, because Haiku may not be enabled in every account or region. In a session that uses only Mantle, the primary model carries them. Selecting a primary model or setting `ANTHROPIC_DEFAULT_HAIKU_MODEL` changes which model does this work.